A claude.ai organization is the wrong place for an OAuth app that supports signing in with Claude (beta). The app is created in a Claude Console organization, which must be on the first-party Claude API (`api.anthropic.com`), and the person creating it needs the Admin role there. Teams whose only access to Claude is through a cloud platform create a separate organization on the Claude API to hold the app.